Beta headers cannot be sent through the Claude for Foundation Models Swift package. The package connects Claude to Apple's Foundation Models framework and is limited to the Messages API capabilities that Apple's provider protocol can express. Beta headers have no representation in that protocol. The restriction holds even though the package is itself in beta and targets the server-side language model API introduced in the OS 27 betas.